Duplicate callbacks on rejoin are avoided by removing listeners when a Flutter app is done with a Zoom Video SDK session. The same teardown should leave or end the session and free the helper and client resources. Separately, SDK version compatibility should be checked again ahead of any deployment update. All of this is set out in the fifth check of the Video SDK Flutter 5-Minute Preflight Runbook, part of the Zoom plugin for Claude in anthropics/knowledge-work-plugins.